The Claude Sonnet 5.6 migration guide holds the steps for moving an application off Claude Sonnet 4.5. Anthropic notified developers on September 30, 2026 that `claude-sonnet-4-5-20250929` would retire on the Claude API on November 30, 2026, and it listed a single recommended replacement, `claude-sonnet-5-6`. Code that used the dateless ID `claude-sonnet-4-5` was included in that retirement and has the same replacement.